**October 2026 dollars for each linked organization (Python)**

Printing a dollar figure per child organization takes one request and a division by 100, since Claude's cost amounts arrive as decimal strings in cents. The range ends at November 1 because `ending_at` is exclusive. With a parent-level `read:analytics` key, the Anthropic Python SDK method is `client.beta.organization.analytics.cost.list`, part of the Usage and Cost Analytics API (beta). Children with HIPAA readiness enabled are silently absent from its results.

```python
from decimal import Decimal

import anthropic

client = anthropic.Anthropic()

rows = client.beta.organization.analytics.cost.list(
    starting_at="2026-10-01T00:00:00Z",
    ending_at="2026-11-01T00:00:00Z",
    group_by=["organization_id"],
    limit=100,
)

for row in rows:
    dollars = Decimal(row.cost.amount) / 100
    print(row.group.organization_id, dollars)
```